Before a Model Context Protocol (MCP) proposal on the Extensions Track can be reviewed, working code has to exist: at least one reference implementation, in an official SDK. That precondition comes from SEP-2133. One proposal it applied to is the convention for delivering Agent Skills (folders of instructions for an agent) as MCP resources. This is SEP-2640, known as the Skills Extension, an Extensions Track SEP dated 2026-04-23 whose status is Final.